Every ten minutes, Marisol's script downloads the entire history of messages that Anthropic has sent her game studio and compares it with the previous copy. She wants it to fetch only what is new.

The beta Compliance API's List Review Notices endpoint on the Claude API, `GET /v1/compliance/review/notices`, supports polling. She stores the largest `created_at` (the time Anthropic sent a notice) that she has read and sends it as the at-or-after filter, `created_at[gte]`:

```bash
curl -G https://api.anthropic.com/v1/compliance/review/notices \
    --data-urlencode "created_at[gte]=$LAST_CREATED_AT" \
    -H 'anthropic-version: 2026-10-21' \
    -H "Authorization: Bearer $ANTHROPIC_API_KEY"
```

The script then reads every page by following `next_page`, matches results by `id` against notices it already holds, and stores the new largest `created_at` only after the last page. An Admin API key with the `read:compliance_review_cases` scope can make this call.